A farm cooperative's agent reads grain prices from three exchange websites each morning. Its container still allows all outbound traffic, and the engineer asked to tighten it wants to know which rules to write.

For a deployment of the browser toolset (beta, Python and TypeScript SDKs), the container needs an egress policy: outbound rules that its network enforces. They cover what the URL policy and the driver's request interception can't see.

- Block link-local and private address ranges in both IPv4 and IPv6. The cloud metadata address `169.254.169.254` is among them.
- Allow outbound connections only to the hosts the task needs, here the three exchanges. If the rules match IP addresses, resolve those hostnames when the container starts.
- Allow DNS only to the container's resolver.

Rules enforced outside the container, such as a Kubernetes NetworkPolicy, don't see loopback inside it, so a page could still reach anything listening there.